Our finance team already approved a spending commitment with Anthropic. If we want one of the partner tools on Claude Marketplace, can we use that money instead of filing a fresh budget request?

Yes, provided your organization is eligible. Through a Claude Marketplace purchase, an eligible organization with an Anthropic commitment can put a portion of that commitment toward eligible agents and products from participating partners. The spend comes out of budget that has already been approved, which is why no new budget request is needed. Keep the limits in mind: it is a portion of the commitment, and both your organization and the product must qualify. Buying through Claude Marketplace is in limited preview, so confirm eligibility with your account team or by selecting "Request to buy".